**Q: We run Claude on both Claude Platform on AWS and Claude in Microsoft Foundry. Which tools show our spend on each?**

For Claude Platform on AWS you have two views. The Claude Console, which you access through the AWS Console, gives a real-time cost breakdown. AWS Cost Explorer shows aggregated Claude Consumption Units (CCUs), the marketplace invoicing unit priced at $0.01 USD each.

For Claude in Microsoft Foundry, Azure Cost Management shows aggregated CCUs.

When you want to see how current spend on Claude Platform on AWS breaks down, open the Claude Console from the AWS Console. When a total is enough, use the cloud provider's own tool and convert it to dollars: an aggregated figure of 8,000 CCU represents $80 USD of fees before tax.